**Q: I've worked with plenty of integrations, and I recall the WisdomAI plugin having both list and get tools for its domains. Correct? What are the exact names?**

Correct. The WisdomAI plugin's Claude marketplace listing includes seven domain tools that begin with `list_`:

```
list_domains_v2
list_domain_entities
list_domain_knowledge
list_domain_metrics
list_domain_relationships
list_domain_synonym_sets
list_domain_tables
```

It also includes these retrieval tools that begin with `get_domain_`:

```
get_domain_entity
get_domain_knowledge
get_domain_metric
get_domain_synonym_set
get_domain_table_descriptions
```

Two names are easy to misremember. The tool for listing domains is `list_domains_v2`, with a plural "domains" and a `_v2` suffix. The retrieval tool for tables is `get_domain_table_descriptions`, while the listing tool for tables is `list_domain_tables`.